A second Anthropic organization that wants a bucket for customer-owned storage can't have one that another organization has already attached. The encryption side is similarly lasting: there is no taking back a customer-managed key after attachment. On Claude Platform, a company takes on these effects when it attaches its bucket, and its key if it uses one, to a workspace with Enterprise Frontier Safeguards (EFS) on.